A plugin author named Tomas already reacts to Claude Code events with shell scripts, but he now wants his plugin to draw something in the interface as well. He also worries that changing approach would break the scripts his users have set up.

What he wants to build is a mod. A Claude Code plugin can register hooks as JavaScript functions, and Claude Code calls those functions in its own process. Such functions can act on events and can also draw in the interface. A plugin that registers them is called a mod.

His users lose nothing. The regular hooks, meaning user-defined shell commands, HTTP endpoints, MCP tool calls, LLM prompts and subagents that run automatically at lifecycle points, keep working alongside mods. Tomas can write the JavaScript functions for the visual part and leave the existing shell scripts in place.